**Q: People on our Claude Enterprise plan write custom instructions in claude.ai and in Cowork. Which call returns that text, and what credentials does it take?**

Use the Compliance API's user preferences endpoint:

```
GET /v1/compliance/organizations/{org_uuid}/user_preferences
```

It arrived on October 15, 2026, in beta for Claude Enterprise organizations. It returns what each member saved as **Instructions for Claude** in claude.ai and as **Global instructions** in Cowork. Authenticate with the Compliance Access Key you already have, with the `read:compliance_user_data` scope.

An empty result can mislead. On January 5, 2027, the endpoint began withholding saved instructions for some members who were part of a domain claim or who started moving their personal account's data into an organization. Those members appear to have no instructions, even if they save new ones later.